**How to switch a Claude Code behavior off or on with a variable**

To switch a behavior off through the environment, give its toggle variable the value `0`, `false`, `no`, or `off`. To switch it on, use `1`, `true`, `yes`, or `on`. Uppercase, lowercase, and mixed spellings are all accepted. These eight words and digits are what Claude Code's on/off environment variables understand. The rule has exceptions, because certain Claude Code variables, such as `CLAUDE_CODE_TMUX_TRUECOLOR`, look only at whether a non-empty value is present and not at what the value says.